An MCP server that receives an agent's signed JWT from self-hosted Claude Managed Agents gains the ability to act as that agent at the token's audience for as long as the token is valid. For that reason, only servers with a trusted operator should get one. The server's settings file lets you restrict the destinations: in the `agent_identity` section, every audience has a list of URL prefixes for the MCP servers that can receive its tokens. That list is called `urls`.